**Closing the connection when a Ruby MCP client finishes**

Whether a session ends normally or with an error, a Ruby client for the Model Context Protocol (MCP) should leave no transport open, and it should cope with a server that disconnects. The "Build an MCP client" Ruby tutorial puts the closing step for its stdio transport in a small method:

```ruby
def cleanup
  @transport&.close
end
```

To make certain that this method runs, the recommended Ruby construct is `begin`...`ensure`, with the cleanup call placed in the `ensure` part.